# Token usage on Claude API OpenTelemetry spans

Token usage in Claude API OpenTelemetry traces is recorded in more than one place. A span is one step in a trace, a single request produces several spans, and the request's token usage appears on several of them. Summing usage over all the spans in a trace therefore counts the same tokens more than once.